`permissions: id-token: write`, set alongside `contents: read`, is the first half of a Workload Identity Federation workflow for the Claude API, because GitHub issues an OIDC identity token only to jobs that request one. The second half is a step, placed ahead of the script, that fetches the token with the audience `https://api.anthropic.com` and saves it at the path in `ANTHROPIC_IDENTITY_TOKEN_FILE`.

```yaml
permissions:
  id-token: write
  contents: read
```

```yaml
- name: Fetch GitHub OIDC token
  run: |
    curl -sS -H "Authorization: Bearer $ACTIONS_ID_TOKEN_REQUEST_TOKEN" \
      "$ACTIONS_ID_TOKEN_REQUEST_URL&audience=https://api.anthropic.com" \
      | jq -r .value > "$ANTHROPIC_IDENTITY_TOKEN_FILE"
```